**Nothing returned after the first streamed turn of a thread**

A Java service streams the opening turn of a Claude API message thread (beta), asks the SDK helper for the finished response, and receives nothing. A refusal explains this. After a refused turn, the helper's accessor still points at the prior turn's response, and a first turn has no prior one. C#, Go and PHP act the same, so code in these four languages watches the stream's events for `stop_reason: "refusal"`. For other turns, the finished response comes from `thread.lastMessage()` in Java, `thread.LastMessage` in C#, `thread.LastMessage()` in Go and `$thread->lastMessage()` in PHP.